**Q: Two telemetry gripes with Claude Code: I could see effort on `api_request` events but not in traces, and I can't match dumped API responses to their requests. Has either been fixed?**

Both were addressed in Claude Code 2.1.274 (September 17, 2026). The release added an `effort` attribute to the `claude_code.llm_request` OpenTelemetry trace span, matching what the `api_request` event carries.

For the raw dumps, it improved the output of `OTEL_LOG_RAW_API_BODIES=file:<dir>`, the setting that logs raw API bodies to files in a directory you name in place of `<dir>`. The output gained a new `index.jsonl`, and events gained `request_body_id` and `message.id` attributes. Together these link each response to its request file and to its message in the transcript.